**Decision guide: does the Redis Development plugin match the job?**

A developer who works with Redis and is browsing the Claude plugin marketplace can check the Redis Development plugin (slug `redis-development`) against a few questions. The answers rest on what its marketplace listing claims.

**Does the work need the official documentation?** The plugin offers live lookup of the official redis.io documentation. The listing presents this as an extra alongside the plugin's best-practice guidance, joining it to the topic list with the word "plus".

**Is the question about how data is stored or retrieved?** Three of the five best-practice areas apply here: data structures, the query engine and vector search.

**Is the concern speed?** The remaining two areas are caching and performance optimization.

**Does the task span both kinds of help?** Consider a developer who is adding a Redis cache to an application and also wants to check what the official documentation says. Caching is one of the named best-practice areas, and the redis.io lookup addresses the documentation need, so both parts fall within what this one plugin describes.

**Is the topic outside the five areas?** The listing names only data structures, the query engine, vector search, caching and performance optimization as subjects of its best practices. To see what the plugin actually contains before installing it, follow the "View source" link on https://claude.com/marketplace/plugins/redis-development. That page showed 2,878 installs when it was recorded.